`anthropic[vertex]`, `@anthropic-ai/vertex-sdk` and `Anthropic.Vertex` are what to install for Anthropic SDK support of Claude Models on Google Cloud (Google managed) in Python, TypeScript and C#, in that order. They provide `AnthropicVertex` in Python and TypeScript and `AnthropicVertexClient` in C#.

```bash
# Python
pip install -U "anthropic[vertex]"

# TypeScript
npm install @anthropic-ai/vertex-sdk

# C#
dotnet add package Anthropic.Vertex
```